**Q: What's actually in the agents part of the Claude Bedrock course?**

The "Agents" module of Claude Academy's "Claude with Amazon Bedrock" course consists of 7 lessons and shows two Anthropic tools in action. The first is Claude Code, which accelerates development workflows. The second is Computer Use, which automates UI (user interface) interactions. Integration patterns for MCP, the Model Context Protocol, are included in the module as well. If you want to speed up your own coding work, Claude Code is the relevant half. For automating interactions with a user interface, the Computer Use material is the part to study.